**Troubleshooting: wrong tunnel ID on a Docker Compose MCP tunnel**

**Situation.** A troubleshooting fix indicates that a Claude Enterprise MCP tunnel on Docker Compose has the wrong tunnel domain or ID.

**Background.** The setup component records both values during its first run and cannot check the domain. The repair is an ordered procedure, and its Docker Compose commands all run in the install's deployment directory.

**Edit.** On the first host, open `.env` and correct `TUNNEL_DOMAIN`, `TUNNEL_ID`, or both. Leave the change undeployed.

**Check credentials.** A domain-only error needs none, so proceed to deployment. The same shortcut applies when the connect token is on the correct tunnel's page, the certificate authority (CA) fingerprint is listed there unrevoked, and setup never passed with another tunnel's setup token. All three must hold.

**Store a connect token if it is missing.** When the install's connect token is not on the correct tunnel's page, ask an Owner for one there and write it to `data/connect-token`:

```bash
(
  sudo -v && printf 'Connect token: ' && read -rs TOKEN; echo
  [ -n "$TOKEN" ] && printf %s "$TOKEN" |
    sudo install -m 0400 -o 65532 -g 65532 /dev/stdin data/connect-token &&
    sudo ls -l data/connect-token
)
```

**Verify.** The listing should carry the current time and a file size greater than zero.

**Added hosts.** Do not run this command yet on hosts added after the first. Their tokens are stored when a later step of the correction directs it.